**`run_tool` raises on every failure, including unrecognized names**

`run_tool` is the application-written dispatcher in an example Python calendar agent on the Claude API, mapping a tool name to the code that handles it. In the error-handling version it never returns an error dict. Each failure is raised, and the agent loop's `except` branch marks the resulting `tool_result` with `is_error`.

```python
def run_tool(name, tool_input):
    if name == "create_calendar_event":
        if "attendees" in tool_input and len(tool_input["attendees"]) > 10:
            raise ValueError("Too many attendees (max 10)")
        return {"event_id": "evt_123", "status": "created", "title": tool_input["title"]}
    if name == "list_calendar_events":
        return {"events": [{"title": "Existing meeting", "start": "14:00", "end": "15:00"}]}
    raise ValueError(f"Unknown tool: {name}")
```